**`UserMessage.tool_use_result` and built-in tool schemas (Python Agent SDK)**

`UserMessage.tool_use_result` is where you read the output of a built-in Claude Code tool in the Python Agent SDK. The SDK exports no types for these tools' input and output schemas; the documented schemas describe the structure that appears in messages. Keys are spelled exactly as Claude Code emits them, for example `agentId` in the `Agent` tool's output. A key annotated `| None` with a "present when" or "optional" comment is left out entirely when it doesn't apply.